Each week, a podcast producer named Yusuf ends up with cover art, a teaser clip, an audio excerpt and a show-notes file. He wants to share these and later learn two things: how each network is doing overall, and whether one particular teaser drew a response.

Postiz, Nevo David's social media automation plugin for Claude Code, handles both parts. Its media uploads accept images, videos, audio and documents, the four kinds of file Yusuf has. Its analytics tracking works at two levels: platform-level engagement and engagement on an individual post.

Yusuf sets the `POSTIZ_API_KEY` environment variable and then works through prompts. For the cover art, he can write "Upload this image and create a post with it on Instagram". When he wants numbers afterward, "Show me analytics for my recent posts" is the example prompt for post performance.